The hard-to-undo settings in a Claude Enterprise rollout number four: domain claiming, how many organizations to run, the group mapping, and retention. Reviewing them is one of the steps that turns planning notes into the rollout plan presented at the stakeholder kickoff. Each of the four has to be in one of two states before that meeting: already decided, or on an owner's desk with a decide-by date attached.